Seven Anthropic SDKs offer the tool runner, a beta feature that runs tools when Claude calls them and manages the surrounding conversation. The languages are Python, TypeScript, C#, Go, Java, PHP, and Ruby. Tools are defined with each SDK's own helpers: Python uses the `@beta_tool` decorator, TypeScript uses `betaZodTool()` or `betaTool()`, and C# uses `BetaRunnableTool`.